# The Team Chat Preflight Runbook in the Zoom Plugin

The GitHub repository anthropics/knowledge-work-plugins includes a partner-built Zoom plugin, a Claude plugin for planning, building and debugging Zoom integrations. One of its files, `skills/team-chat/RUNBOOK.md`, is titled the Team Chat 5-Minute Preflight Runbook. It is a short checklist intended for use before deep debugging begins, and its purpose is to catch the most common Zoom Team Chat failures quickly.

The runbook states its own status. The standard entrypoint of an agent skill is `SKILL.md`, which also serves as a navigation convention for larger skill docs. The runbook, by contrast, is an operational convention that is recommended but not required as a skill file.

Its first check asks which kind of integration is being built, and there are two. A user-type integration works with the Team Chat API, authenticates with user OAuth and calls endpoints under `/v2/chat/users/...`. A bot-type integration works with the Chatbot API, authenticates with client credentials and calls `/v2/im/chat/messages`. The runbook's warning on this point is blunt: "If this is wrong, everything else will fail."

The second check concerns the two Zoom OAuth addresses. The authorize URL is `https://zoom.us/oauth/authorize`, and the token URL is `https://zoom.us/oauth/token`. The remaining checks, on environment files, routes, curl probes, the browser and the OAuth callback, come after these two in the runbook's order.